**How to configure a streaming client for strict tool use on Claude Opus 5.6**

Strict tool use makes a tool call's input conform to the tool's JSON schema. This procedure prepares a streaming Messages API client for it on Claude Opus 5.6, and the same steps cover structured outputs, the feature that binds a JSON response to a schema.

**Step 1: Size the token limit.** Work out how much output you expect, counting thinking, and set `max_tokens` to about twice that. The field is `maxTokens` in Java and PHP and `MaxTokens` in C# and Go. The margin exists because a response can use more output tokens than it returns.

**Step 2: Lengthen idle timeouts.** Output reaches you in larger pieces, and up to 30 seconds can pass between events. A client that gives up after 10 silent seconds can cut off a healthy stream.

**Step 3: Add 429 and 529 to the retry list.** The API can return either status while it compiles a JSON output schema.

**Step 4: Track which tool calls finished.** Mark a call complete when its `content_block_stop` event arrives. A call without that event is unfinished, so don't execute it and don't include it in the next request. Be ready for that stream to close with an `error` event.

**Step 5: Let the stop reason decide.**

| Stop reason | Action |
|---|---|
| `tool_use` | Run the tool calls |
| `end_turn` | Use the JSON output |
| `schema_enforcement_failed` | Discard the response and retry a limited number of times |

No other stop reason permits running a tool call or trusting a JSON output. On Amazon Bedrock, a schema mismatch surfaces as an error in place of the third stop reason.